Effort, passed through `outputConfig:` in the Anthropic PHP SDK, is the control for thinking depth on Claude Opus 5.6, Claude Sonnet 5.6 and Claude Opus 5.5. It fills the role that a thinking budget cannot, since these always-thinking models return a 400 when a budget is sent. A request that sets no effort runs at `medium` on all three. Claude Opus 5 differs, with a default of `high`.